Resources is the Inspector tab of the Claude Console session viewer that inventories what a Claude Managed Agents (beta) session had mounted and what it produced. Mounted files, repositories, and memory stores appear at their container paths, and each store shows its memories and the changes this session made to them. The tab also lists files the agent wrote to `/mnt/session/outputs` and the skills attached to the session's agents. Viewing it requires the Developer or Admin role.